Adding a tool to the `tools` list halfway through a Claude Fable 5.2 session invalidates the thinking blocks that come after it. So does rebuilding `system`, editing an earlier message, or compacting history in client code. By default, the next request that sends such a block back fails with a 400 error. To have the API discard the block and carry on, set `prefix_mismatch_behavior` to `"drop_block"`, keeping in mind that dropped blocks can increase output tokens.